Lead generation, email verification, and contact enrichment are the three purposes for which one plugin in the Claude marketplace says it helps users draw on Tomba's capabilities. Tools are only part of what it supplies for this work, since the listing also mentions resources and prompts. The plugin offering that combination is the Tomba MCP Server, an MCP server that integrates with the Tomba.io API.